**What ultrareview checks before a cloud session starts**

Ultrareview is the Claude Code review that runs in a cloud session. You start it with `/code-review ultra` or the `claude ultrareview` subcommand. Before the session starts, Claude Code confirms that the review has what it needs, and it refuses when something is missing.

*Shared history.* A branch review covers the diff between your branch and a base branch. That diff needs a merge-base, meaning a commit the two branches share. When `git merge-base` finds none, Claude Code can refuse with a message such as `Could not find merge-base with main`. The refusal has an exception: if Claude Code can verify that the clone is complete, and the clone has at least one branch, it reviews every tracked file instead. The refusal therefore appears in two situations: Claude Code can't verify that the clone is complete, or the repository is one where it can't diff every tracked file.

*At least one ref.* Claude Code packages the repository as a git bundle to upload it, and a repository with no branches or other refs can't be bundled. Such a checkout is refused with `Your checkout has no branches (detached HEAD only), which cloud review can't bundle`.

*GitHub access.* A pull request review, started with `/code-review ultra <PR#>` or `claude ultrareview <PR#>`, clones the repository in the cloud using the GitHub account connected to your Claude account. Claude Code first asks the server whether that account can reach the pull request's repository, and it refuses the launch if the clone would fail. A launch refused for this reason spends no free run and bills no usage credits.